A junior developer at a media company wrote a check meant to report whether Claude Code settings are shared company-wide or split by group. It compares the `mode` value from the API response directly with the text "organization", and the comparison never matches.

The response comes from the Claude API's Get Claude Code Managed Settings Configuration endpoint, `GET /v1/organizations/claude_code/managed_settings/configuration`. There, `mode` describes how the organization serves managed settings, and it is an object, not a plain string. The value to compare sits one level down, in its `type` field:

```json
"mode": {
  "type": "organization"
}
```

That `type` is either `organization`, where all members get the organization settings, or `rbac_groups`, where settings follow role-based access control (RBAC) Group membership. The fix is to read `type` inside `mode` and handle both values. The endpoint is a beta for Claude Enterprise organizations only and needs `anthropic-beta: ce-claude-code-managed-settings-2026-10-06` on every request.